Live work on a Google Tag Manager container from Claude can go through a PaidSync connector that connects to mcp.paidsync.ai, and PaidSync's listing says that approval is requested from the user before any change is made. A container export serves as the other way to supply the data. Both routes belong to the Claude marketplace plugin that bundles this connector, Google Tag Manager Skills by PaidSync.ai.